**Q: Valuation charts in Anthropic's initiating-coverage skill, besides the DCF heatmap and the football field?**

Task 4 of the initiating-coverage skill, in Anthropic's financial-services repository, lists these required Valuation charts beyond chart_28 (the DCF sensitivity heatmap) and chart_32 (the football field of valuation ranges):

- chart_29: DCF Valuation Waterfall
- chart_30: Trading Comps Scatter Plot
- chart_31: Peer Multiples Comparison
- chart_33: Price Target Scenarios
- chart_34: Historical Valuation Multiples

DCF means discounted cash flow, and "comps" are comparable companies. The skill's heading for this group says "6 additional charts beyond chart_28 and chart_32", but the list beneath it names only the five above. Together with the two mandatory charts, the valuation set runs from chart_28 through chart_34.